**Comparing `/search` and `/digest` in the Enterprise Search Plugin**

The Enterprise Search plugin, listed in the Claude marketplace, lets users look across their company's email, chat, documents and wikis from one place instead of moving from app to app. Its listing describes two commands, `/search` and `/digest`, which do different jobs.

| | `/search` | `/digest` |
|---|---|---|
| Purpose | Queries across all sources at once | Generates activity summaries |
| Time | Offers the `after:` filter | Covers daily or weekly activity |
| Other features | Supports filters like `from:`, `in:` and `type:` | Groups by topic and highlights action items and decisions |

`/search` is the command for a person who has something specific to find. It sends a query to all sources together, where a source is one of the company tools connected to the plugin. Filters can be added to the query, and the listing names four as examples: `from:`, `in:`, `after:` and `type:`.

`/digest` suits a person who wants an overview of activity. It produces a summary on a daily or a weekly basis. The material in the summary is arranged by topic, and two kinds of item are called out within it: action items and decisions.

A user with a question to answer would therefore reach for `/search`, while a user catching up on a day or a week of activity would run `/digest`.